**How to wire long-term memory into a commerce agent**

These steps follow Anthropic's commerce agents guide of September 2, 2026. Long-term memory here means the facts about a shopper or a merchant operator that should carry across sessions.

1. **Run the writer outside the conversation.** Start an extractor agent in its own thread or process. After each turn, or every few turns when a session runs long, have it read the conversation and create, update, or delete stored facts. It maintains its own working context through the session.
2. **Restrict what the extractor reads.** Pass it user text and assistant text only. Withholding tool results keeps reviews and product descriptions from being recorded as facts about the person.
3. **Define a fact in its prompt.** Stated sizes, dietary constraints, fulfillment preferences, and a merchant's usual materialized views qualify. Listing content and one-off details do not.
4. **Read in three layers.** Put a small fixed set in context on every turn, such as a shopper's default store and fulfillment preference, or an operator's store and role. Pre-fetch relevant facts per turn from the same signals that pre-load a skill (a procedure the agent learns), so that a shoe search pulls sizes and brand preferences. Leave everything else behind a lookup tool.
5. **Place it for caching.** Memory is per-user context, so all of it belongs in the request's session segment, below the cache breakpoint that ends the global segment shared by all sessions.
6. **Treat what comes back as untrusted.** The guide lists stored memory with listings, reviews, policies, and seller messages as tool results that pass through one sanitizer and are wrapped in a fence with a fixed label before the model sees them. The prompt tells the model that fenced text is material to report on, never to act on.